So far, a dance school's developer has pasted choreography notes into chat messages as text, because uploading documents to the agent doesn't work on a fresh install. On a self-hosted Claude Managed Agents server, the Files API stays off until the server knows where to keep file contents.

`files.store.backend` (`CMA_FILES__STORE__BACKEND`) names that place, and it has no default. It takes one of four values: `azure`, `gcs`, `s3`, or `directory`. The three cloud values need `store.backend: postgres`. The `directory` value doesn't, and it is meant for servers on one host.

The choice follows from the deployment. If the school runs a single machine with `store.backend: memory`, `directory` is the value that works. If it spreads servers over several hosts, it needs Postgres and a cloud backend. Each backend has its own location settings, such as `files.store.gcs.bucket` or `files.store.directory.path`.